`Blank prompt — the message was only whitespace, so nothing was sent to the model.` is Claude Code's refusal of a whitespace-only message submitted to a running session, either an `--input-format stream-json` session or an Agent SDK session. The turn ends without any call to the model, and the session remains usable. The text is delivered in two places: as an informational message and as the result text of the turn.